# Decision guide: one Skill or several, named or automatic

Claude for Financial Services Skills are six tools for financial professionals: comps analysis, Discounted Cash Flow (DCF) modeling, initiating coverage research, strip profile creation, due diligence data pack creation and Earnings Analysis. They are in research preview and available only to Claude for Financial Services users who sign up on the waitlist, and Enterprise customers should ask their account manager about priority access. Two decisions come up when planning work with them.

## Should the work use more than one Skill?

Often it should. Many workflows gain from combining Skills instead of relying on a single one. New coverage of a company is the typical case: the initiating coverage research Skill starts the coverage, and the DCF modeling Skill then handles the valuation.

| What you need | Skills to use |
|---|---|
| A peer benchmarking table | Comps analysis |
| A 1-2 page company summary for a pitch book | Strip profile creation |
| New coverage plus a valuation | Initiating coverage research, followed by DCF modeling |

## Should the prompt name the Skill?

Claude determines from the request when a Skill is needed, so "Create a DCF model for Company XYZ" is enough to trigger DCF modeling. Appending an instruction such as "please use DCF skill" guarantees that Claude uses it.

The deciding question is whether the deliverable has to fit an existing workflow. If it does, a single prompt should carry both the name of the skill and the format the output needs. A comps spreadsheet that must match how a team reads it is one such case. The habit is not specific to finance, and it holds beyond these six Skills whenever a deliverable must slot into an established process.